Nothing changes for members of a Claude Enterprise organization on the day model controls first appear, because all models start out enabled and set to their highest effort level, both organization-wide and in custom roles. Once an administrator narrows things, a role can only work inside the organization's choices: an organization-disabled model stays out of reach for every role, and no role's maximum effort level can exceed the organization's maximum for that model. This arrangement, with the organization as ceiling and custom roles beneath it, is the two-level structure of model access settings.